A case reviewer receives clinical notes that are thin and hard to interpret. She worries that an automated assessment will carry on as if it had understood everything.

The Prior Authorization Review skill, from the anthropics/healthcare GitHub repository, sets a threshold for this in its Intake & Assessment subskill. Overall extraction confidence is the average of the confidence scores from pulling clinical data out of the documentation. If it is below 60%, the skill tells Claude to display "LOW CONFIDENCE WARNING - Extraction Confidence: [X]%", list the low-confidence areas and offer three options:

1. Continue, which may result in a pend or denial.
2. Request additional documentation.
3. Abort.

The list of weak areas shows the reviewer where the notes fell short, so she can decide whether asking the provider for more records is better than continuing.